# One platform, with and without Claude API user profiles: a comparison

Picture a platform where many customers use Claude through the platform's product. These are its end customers, and Anthropic ties all of their requests to the platform's organization. The table shows what changes when the platform adopts user profiles.

| Question | Without user profiles | With user profiles |
|---|---|---|
| What does a request for an end customer carry? | No user profile ID | The ID of that customer's user profile |
| What can one customer's usage lead to? | A restriction or ban on the whole organization | A restriction or ban that can apply to one user profile instead |

The right-hand column takes two actions. The platform creates a separate user profile for each end customer, and it sends the matching profile's ID on every Claude API request made for that customer. With those IDs, Anthropic can tell any one customer's traffic from the platform's own usage and from the traffic of the other customers.

The platform gets this separation without saying who its customers are. Neither creating a user profile nor using one requires it to share identifying information about them.

The comparison applies only where end customers exist. A company that is the sole user of its own Claude integration doesn't need user profiles, since the deciding question is who the requests are for.